A logistics developer wants Claude to call her own functions, such as one that looks up a shipment. So far she has been running the lookup herself and pasting the result into the prompt.

She should take "Tool use with Claude", the fourth section of the Claude Academy course "Claude with Google Cloud's Vertex AI". After Introducing tool use and Project overview, its lessons are Tool functions, Tool schemas, Handling message blocks, Sending tool results, Multi-turn conversations with tools, Implementing multiple turns, Using multiple tools, The batch tool, Tools for structured data, The text edit tool and The web search tool. The section ends with "Quiz on tool use with Claude", a 5-minute quiz that is Quiz 4 of 9 in the course.